A first-year student sits down before her Contracts class with twenty minutes and a large stack of rule cards, and she has no idea which ones to look at first. The flashcards skill in the law-student plugin of Anthropic's claude-for-legal repository settles the order in its `--drill` mode:

```
/law-student:flashcards Contracts --drill
```

Each card carries a bucket (new, learning, review or mastered) and a next review date. Cards where `next_review <= today` come first, provided their bucket is not mastered. New cards she has not yet attempted come second. On a day when nothing is due and nothing is new, the skill has Claude ask whether she wants to review her mastered cards, an option meant to prevent decay of rules she has already learned.